What will Claude be told to execute once an Agent Skill is deployed? An enterprise reviewer answers by writing down each tool reference, each file operation and each bash command that the Skill contains. If that list shows both a way to read files and a way to use the network, the risk of the two in combination needs consideration. This work is the review checklist's step for identifying tools and commands, done for third-party and internal Skills before deployment.